# Worked Example: From an SQS Trigger to a SAM Deployment with the AWS Serverless Plugin

Suppose a developer wants a Lambda function that processes messages from an SQS queue, and is using Claude with the AWS Serverless plugin. The prompts quoted here come from the plugin's marketplace listing, which says that the plugin's skills activate automatically based on context.

**Creating the function.** The developer types "Create a new Lambda function triggered by an SQS queue". This falls within the plugin's core AWS Lambda skill, which covers full-lifecycle serverless development, including initializing projects and configuring event sources. SQS is one of four event sources that the listing names for the skill, along with DynamoDB, Kinesis and Kafka. Since the prompt mentions no language, the TypeScript default applies. Asking for Python or JavaScript would get either of those.

**Deploying it.** Next comes "Deploy my serverless app using SAM". CDK is the plugin's default, and SAM, like CloudFormation, is supported on request. Deployment is the subject of the AWS Serverless Deployment skill, which handles production deployment workflows, SAM template validation, container-based local testing and the generation of infrastructure as code.

**Tuning it.** Later the developer asks, "Help me debug cold starts in my Lambda function". Cold-start mitigation belongs to the core AWS Lambda skill, as do performance tuning and observability with CloudWatch and X-Ray.

The listing offers two more prompts for other needs: "Set up an EventBridge rule to route events to my Lambda" and "Build a durable function workflow with retry and checkpoint logic".